**I'm reading the QuickDesign skill for Claude Code. When it shows me an edited image and asks "does this banana look right?", why does it ask in plain text when it has a clickable picker?**

The QuickDesign skill's `confirmation-rules.md`, part of the quickdesign plugin in the anthropics/claude-plugins-community repository, tells Claude to do exactly that. `AskUserQuestion` is the tool that shows a clickable picker of 2-4 options, and a "banana" is a Nano Banana image edit. For open-ended approval where you might want to type custom feedback, the rules say to skip the picker and use a normal prose pause. They grant that the picker's free-form `Other` field is fine, but they reason that what you actually want to say about the image is more nuanced than 4 buttons can hold.